`error.type` cannot separate the two 404s that the Claude Compliance API's local session endpoints (for sessions on users' machines) return, because both use `not_found_error`:

```json
{
  "error": {
    "type": "not_found_error",
    "message": "Local sessions are not available."
  }
}
```

This body means that the endpoints are unavailable to the parent organization. The other response differs in its message, `Local session not found.`, which means that the ID matches no readable session. A client has to compare the message text.